"Confirm Event/State Handling" is step 4 of the Video SDK React Native runbook in the partner-built Zoom plugin, found in the anthropics/knowledge-work-plugins repository. It gives three instructions for a Zoom Video SDK React Native app. Participant state should be keyed by user/session IDs. Subscribe and unsubscribe transitions should be reconciled for video, audio and share streams. Reconnect events and device-change events should be treated as first-class state transitions.